A Skill always has a label meant for people to read, one line long and no more than 255 characters. If its creator leaves the label out, the SKILL.md frontmatter field `name` supplies it. More than one Skill can carry the same label, because it is not unique. The Anthropic Terraform provider's `anthropic_beta_skill` data source exposes this label as the read-only `display_name`.

```terraform
data "anthropic_beta_skill" "lookup" {
  find_one_by = {
    source = "anthropic"
  }
}

output "skill_label" {
  value = data.anthropic_beta_skill.lookup.display_name
}
```